**Q: New to Claude Cowork. How do I hook it up to the systems we use at work, and does it get access to everything once I do?**

The feature you want is connectors, which let Claude Cowork work directly with your systems. To set them up, navigate to **Customize → Connectors** in Cowork. As for access, you control the permissions and access. Connecting tools is one of the setup steps in Anthropic's "Open a new role" HR use case, alongside trying the Human Resources plugin and setting a working folder, because Cowork is more powerful when it can work directly with the systems you use.